**Q: I like knowing what a command will do before I run it. Could you walk me through what happens, in order, when I type `/productivity:update` with no options?**

That runs the default mode of the `update` skill in the productivity plugin from Anthropic's anthropics/knowledge-work-plugins repository, which lays out seven steps for Claude:

1. Load the current state (`TASKS.md` and the `memory/` directory).
2. Sync tasks from external sources.
3. Triage stale items.
4. Decode tasks to find memory gaps.
5. Fill those gaps.
6. Capture enrichment, meaning extra context found in tasks.
7. Report.

The final report summarizes task and memory changes. The skill's sample begins "Update complete:" and includes the line "Memory: 2 gaps filled, 1 project enriched".